**Server-side fallbacks on refusal**

Fallbacks that happen on the server when a request ends in a refusal were supported in the Anthropic C# SDK's Amazon Bedrock package starting with a release dated 2026-06-09. They were announced together with support for two models, `claude-fable-5` and `claude-mythos-5`. The release in question was Anthropic.Bedrock 0.9.0.